**Can my code assume every stopped response carries a token?**

*I'm writing a wrapper around Resumable Messages that reads the resumption token whenever a Claude API response stops early. Is it safe to treat the token as always present?*

No. Resumable Messages, currently in beta, are built for long responses, and a short response might not be given a resumption token. The API can pause a turn and return a token, but it doesn't promise one for every stop. Have your wrapper check for the token first: when a turn can be resumed, `stop_details.resumption` has the type `available` and holds it. Give the no-token case its own path, since there is nothing to resume with and the response can be unfinished.